Marisol maintains the booking site for a small chain of climbing gyms. After a wrist injury, long stretches of typing hurt, and she wondered whether she could speak her requests to Claude aloud while working on the code.

Claude Code on web and desktop supports voice conversations with Claude. To begin one, Marisol opens a session in Claude Code, in either the web or the desktop version, and selects Talk to Claude. That selection starts the voice conversation.

Her plan matters as well. According to Anthropic's changelog, voice in Claude Code is in beta, and it is offered on four plans: Pro, Max, Ultra, and Team. Marisol subscribes to Pro, so the beta covers her, as it would cover a colleague on Max, Ultra, or Team.